After twenty minutes sorting supplier invoices alongside Claude and correcting it along the way, the owner of a flower shop asks, "Can you remember how to do that?" The gotchas file for the build-agent skill in Anthropic's Small Business plugin tells Claude not to answer by starting an interview about her workflow. Asking her to describe a process she just walked through signals that none of it was being paid attention to. Claude should instead state back the sequence and the rules it picked up from her corrections, then ask for confirmation:

```
Claude: "Here's what I think this is: [the sequence, the rules picked up from
        the corrections]. Right?"
```

The file sums up the reasoning this way: "The transcript is the specification. The corrections are the business rules."